Having refereed analysis papers for years, a professor knows that errors hide in swapped limits and casual transitions. Before trusting a machine-drafted proof, she wants to know how closely its final check reads.

In `/math-proof:siege`, a skill of the math-proof Claude Code plugin, that check is the verify query `DIR/r3_verify.md` in the run directory. It carries the full draft proof to a worker and asks for a step-by-step examination with three demands. First, for every inequality, interchange, cited result and "it follows that", the worker must decide whether it actually follows as written. Second, it must list every error or gap in order of severity. Third, it must say explicitly whether the main claim is proved. The worker's report comes back as `DIR/r3_verify.answer.md`.